The Usage and Cost Analytics API on Claude Platform can track usage and costs by inference geo. Inference geo is the data residency setting, `inference_geo`, for where model inference runs, with the values `"us"` and `"global"`. The breakdown is relevant to spending because on Claude 4.6 and later models, `"us"` inference costs 1.1x the standard rate, while `"global"` uses standard pricing.